An auction house plans to catalog its back inventory with Claude Fable 5.2 and also wants an assistant for staff working the live sale floor. The developer priced both at the standard $8 input and $40 output per million tokens.

Two other price schedules are relevant, and both apply equally to Claude Fable 5.2 and Claude Mythos 5.2. Batch processing is half the standard rate: $4 USD per million input tokens and $20 USD per million output tokens. Fast mode is double: $16 USD and $80 USD. The catalog can be budgeted at batch rates, and the floor assistant at fast mode rates if the team chooses it. For Claude Fable 5.2, fast mode is offered in Messages API requests on the Claude API, both Google Cloud offerings, and Claude in Microsoft Foundry deployments hosted on Anthropic, where the ID is `claude-fable-5-2-fast`.